**Test plan: offline checks for a Claude client tool integration**

These tests cover an application that runs its own `get_weather` tool for Claude Sonnet 5.6 through the Claude Messages API. They use a stored fixture shaped like a response that asks for a tool:

```json
{
  "role": "assistant",
  "content": [
    {
      "type": "tool_use",
      "id": "toolu_01A09q90qw90lq917835lq9",
      "name": "get_weather",
      "input": { "location": "San Francisco, CA" }
    }
  ],
  "stop_reason": "tool_use"
}
```

**Test 1: detection.** Given a `stop_reason` of `tool_use`, the parser collects every `tool_use` block. A response has one or more, so add a second fixture with two.

**Test 2: field mapping.** The parser reports `id` as the block's unique identifier, `name` as the tool being used and `input` as the argument object.

**Test 3: message order.** After the tool runs, `messages` has grown by two entries: an `assistant` message, then a `user` message.

**Test 4: untouched content.** The `assistant` entry's `content` equals the fixture's `content` with nothing edited or removed.

**Test 5: result pairing.** The `user` entry has one `tool_result` per `tool_use` block, and each `tool_use_id` copies the `id` of its call:

```json
{
  "role": "user",
  "content": [
    {
      "type": "tool_result",
      "tool_use_id": "toolu_01A09q90qw90lq917835lq9",
      "content": "15 degrees"
    }
  ]
}
```

**Test 6: example validity.** A tool definition can include `input_examples`, an array of sample input objects worth considering when a tool has nested objects, optional parameters or format-sensitive inputs. For any tool that has the field, validate each sample against the same tool's `input_schema`, because all of them must conform to it.